**Mixed 1h and 5m cache breakpoints on the Claude API: what do I get billed for?**

The bill follows three token positions. `A` is the last cache hit (0 if none), `B` is the last 1-hour `cache_control` block after `A` (or `A` itself if there is none), and `C` is the last `cache_control` block. You pay for:

1. Cache read tokens for `A`.
2. 1-hour cache write tokens for `(B - A)`.
3. 5-minute cache write tokens for `(C - B)`.

Suppose `A` is 1,800, `B` is 1,900 and `C` is 2,048. The charge is 1,800 read tokens, 100 1-hour write tokens and 148 5-minute write tokens. Whenever `B` or `C` is larger than `A`, that position is necessarily a cache miss.